**Q: My Amazon product descriptions are in Pinecone, loaded the way the Claude Cookbook shows. How do I get from a shopper's plain-English question to matching products?**

Embed the question and search the index with that embedding. The Claude Cookbook recipe "Retrieval-augmented generation using Pinecone" (published February 18, 2024, in Python, written for the older claude-2.1 model) does this once its index is populated. Voyage AI's voyage-2 model turns the question into an embedding, which is a numeric vector, and Pinecone returns the product descriptions that are semantically similar to it. Here `vo` is the `voyageai.Client`, `index` is the connected Pinecone index, and `USER_QUESTION` holds the question text:

```python
question_embed = vo.embed([USER_QUESTION], model="voyage-2", input_type="query")
results = index.query(vector=question_embed.embeddings, top_k=5, include_metadata=True)
```

Claude is not called at this step. It comes in afterward, to generate search keywords and to write the answer.